The `model` parameter set when creating a Claude Managed Agents dream picks the model that runs the dreaming pipeline, the process that reorganizes a memory store from past sessions. Dreams are in research preview on the Claude API and support only select models: `claude-fable-5-2`, `claude-fable-5-1`, `claude-fable-5`, `claude-opus-5-6`, `claude-opus-5-5`, `claude-opus-5`, `claude-sonnet-5-6`, `claude-sonnet-5-5`, `claude-sonnet-5`, `claude-haiku-5-5`, `claude-opus-4-8`, `claude-opus-4-7` and `claude-sonnet-4-6`.